Source 9 is the number that the `/pre-meeting` skill in Anthropic's Claude for Financial Advisors plugin gives to the research platform, Capital Group being one example. A subagent called `research-read` reads the platform for up to three topics, and each dispatch to it carries the topic alone. The entries that come back are placed first in the Talking Points part of the prep document, as returned. With no topic or no connector, the document says nothing about the platform.